**Five mistaken beliefs about taking a Claude support chatbot live**

*"It works with `streamlit run app.py`, so it can ship."* Streamlit is a Python framework, and it is useful for test-deploying a chat interface around a Claude API chatbot. Python functions called inside a Streamlit app are not the deployment form, however. Real-time support chat requires an API service.

*"An API service is a large project."* The first step is a simple wrapper. Flask or FastAPI, for example, can turn the existing chatbot code into an HTTP service. That service could accept the user's input and return the Assistant response in its entirety.

*"Long answers always mean a long stare at a spinner."* Streaming, which delivers text progressively during generation, reduces perceived response time. Customers begin reading before the reply is finished, and for lengthy answers this can lift engagement and satisfaction.

*"A model with higher base latency is ruled out for chat."* This is not always true. Progressive display softens the impact of longer processing times, so in some cases streaming makes it possible to use a more advanced model that has a higher base latency. The qualifier matters, because this holds in some cases only.

*"More complexity calls for more architecture right away."* The application architecture can evolve as the chatbot becomes more complex, but less exhaustive options deserve consideration before any new layer is added. One of them is prompt engineering: check that the prompts you already have are optimized and delivering as much as they can.